A multi-line message to Claude in VS Code needs `Shift+Enter` for each line break, because pressing `Enter` alone submits what you have typed. These keys apply in the Claude Code extension's input area, found under your conversation at the bottom of the chat panel. That input area is called the prompt box.